Max output on the synchronous Messages API is 128K tokens for Claude Fable 5.2, Claude Opus 5.6, Claude Sonnet 5.6 and Claude Haiku 5.5. A higher ceiling of 300k output tokens exists in beta on the Message Batches API, enabled by the `output-300k-2026-03-24` header. It covers Claude Opus 5.5, Claude Opus 5, Claude Sonnet 5.5, Claude Sonnet 5, Claude Haiku 5.5, Claude Opus 4.8, Claude Opus 4.7, Claude Opus 4.6 and Claude Sonnet 4.6.